Before each run, a sales pipeline agent checks that its stored login for a CRM's MCP server still works. The developer put this check in a startup script inside the cloud sandbox of Claude Managed Agents (beta, header `managed-agents-2026-04-01`), which uses `limited` networking. The login is held as a vault credential of type `mcp_oauth`, and the script asks the Claude API to validate it.

The check fails with status 400 and a message that begins:

```
Requests sent from a sandbox with restricted network access are not allowed to validate a credential.
```

This is the response to requests from a `limited` sandbox that validate an `mcp_oauth` vault credential. The message points to where the request came from. Because the Claude API issues the error, editing `allowed_hosts` does not help. The developer should move the validation call out of the sandbox.